`SDKContextUsage`, the TypeScript Agent SDK type for the structured `/context` report (exported since v0.3.232), changes additively. Claude Code adds new data as optional fields rather than reshaping the fields that already exist. An application should therefore read the fields it knows and ignore any it doesn't recognize.

```typescript
// usage is an SDKContextUsage; other fields are ignored
const { model, total_tokens, raw_max_tokens, percentage } = usage;
```